So that an engineer does not "have to wonder at 3am", Anthropic's oncall-kit spells out five limits on its Claude on-call agent. Instructions found inside logs, alerts or threads are not acted on. Each finding is escalated at most once. A request to edit policy produces a drafted pull request, not an edit. Marking an incident resolved is left to humans. Deploys, reverts, restarts, retries and config or flag changes are off limits even when requested during an incident. The list appears in `ONBOARD.md` under "What it will never do".